"The contract stated 'X.'" reports a fact, but "The contract unambiguously required X" argues a point, and only the first belongs in a statement of facts. Persuasion in that part of a brief comes from ordering and emphasis instead: a chronological account by default, with some facts placed up front, some given one line, and some omitted when they are not needed and do not help. Claude is given this approach by Anthropic's brief-section-drafter skill in the claude-for-legal litigation-legal plugin.